**Arguments of `anthropic_federation_rule`**

The `anthropic_federation_rule` data source in the Anthropic Terraform provider (public beta) has two optional arguments. `federation_rule_id` is a string holding the rule's ID. `find_one_by` is a nested set of attributes with two optional fields: `issuer_id` filters to rules referencing that federation issuer, and `include_archived` is a boolean that includes archived resources and defaults to false.

```hcl
data "anthropic_federation_rule" "by_id" {
  federation_rule_id = var.rule_id
}
```